# Being permitted and having appeared are separate tests for a URL

The `web_fetch` tool in Claude Managed Agents (beta) is governed by more than its `allowed_domains` list. That list names the sites the tool may reach. A second rule requires that the URL has already appeared in the session, in a place that counts.

Five places count. They are the text of a user message, including end-user text that you relay; the description of a `user.define_outcome` event; the address of a web search result; the text of a page `web_fetch` returned earlier, if it is not a PDF and shows the full URL; and the result of a custom tool that Claude called directly, unless it is marked `is_error: true`. A short form such as `example.com/docs` can count without `https://`. A link displayed as words, like "Contact support," cannot always be opened.

Six places do not count: the system prompt, the agent's configuration (its `allowed_domains` entries included), Claude's own output, output from `bash` and the other sandbox tools, MCP tool results, and files attached to a user message. When the agent must fetch a URL that has not appeared, send it in a user message.

Both tests relate to one risk: a fetched URL can carry data to the site it points to. The same risk is why `auto`, the permission policy under which the server allows, denies or pauses each call, is recommended for `web_fetch`. The appearance rule makes it less likely that injected text builds a URL holding private data, yet end-user text, search results, fetched pages and custom tool results can still introduce URLs. Keep `allowed_domains` set, and limit the environment's network as well, because a domain list on `web_fetch` does not limit `bash`. The Messages API has a similar rule with a different list of sources.